Graham's survey files are scattered: the export is in Downloads, the staff list is on his desktop and January's summary is attached to an old email. He wants results split by his company's real teams, saved somewhere he can find them.

In Claude Cowork, the answer is a working folder. Graham drags three files into one folder on his machine and points Claude at it:

```
People / engagement-Q2
  engagement-q2-export.csv
  org-roster-apr.csv
  q1-people-brief.docx
```

These are the raw survey CSV, the org roster used for segmentation and last cycle's brief. Claude reads from the folder and writes the one-page People brief and the action plan back to it, so the results sit next to the data. With both the export and the roster present, team and tenure cuts come from the real org structure.